**`allowedDomains` and `AllowedDomains`: SDK spellings of the web tool fields**

`allowedDomains` is the Java and PHP SDK name for the `allowed_domains` field on the web tools of Claude Managed Agents (beta header `managed-agents-2026-04-01`), and `AllowedDomains` is its C# and Go name. Related fields follow suit. Java and PHP use `blockedDomains`, `userLocation` and `maxContentTokens`, plus `allowedHosts` on the environment. C# and Go use `BlockedDomains`, `UserLocation`, `MaxContentTokens` and `AllowedHosts`, and they also rename the toolset's `configs` array to `Configs`.